An error coming back from the Claude API on a request to a Sonnet model may have a simple cause: the request targets a model that is no longer served there. A Claude changelog entry dated Nov 30, 2026 reports that requests to one such model now fail with an error because Anthropic has retired it on the Claude API. That model is Claude Sonnet 4.5.